**How does `/analyze-fx-carry` measure volatility risk? Realized vol from price history?**

Its volatility step uses the volatility surface, not price history. The command, from the LSEG Financial Analytics Plugin in the anthropics/financial-services repository, tells Claude to call `fx_vol_surface` for the currency pair and extract three readings. The first is the ATM (at-the-money) vol at the target tenor. The second is the 25-delta risk reversal, and the third is the 25-delta butterfly. Historical prices are handled in a separate step with a different tool, `tscc_historical_pricing_summaries`, which supplies spot context for the pair.